**Runbook: collecting and clearing files that code execution created**

*Purpose.* A weekly job asks Claude to build reports with the code execution tool, which runs code in a server-side sandbox container. This runbook explains where the resulting data lives and how to retrieve a report.

**1. Work out which store holds the data.** Two retention rules apply. Whatever the container processed, including uploaded inputs, execution artifacts and outputs, is retained for up to 30 days. A file that code execution created in the Files API follows a separate rule: it remains until you delete it.

**2. Fetch a file by hand.** With the file's ID, call the REST endpoint:

```text
GET /v1/files/{file_id}/content
```

From a terminal, the CLI command for the same operation is `ant files download`.

**3. Fetch a file from application code.** Pick the method for the SDK language in use.

| SDK language | Download method |
| --- | --- |
| Python | `client.files.download()` |
| TypeScript | `client.files.download()` |
| Ruby | `client.files.download()` |
| C# | `client.Files.Download()` |
| Go | `client.Files.Download()` |
| Java | `client.files().download()` |
| Rust | `client.files().download()` |
| PHP | `$client->files->download()` |

Copy the spelling carefully. C# and Go capitalize both `Files` and `Download`, while Java and Rust call `files()` with parentheses before `download()`.

**4. If the report is older than 30 days.** Check the Files API rather than the container. The 30-day limit governs container data, so a report created in the Files API should still be there unless someone deleted it.

**5. Clean up deliberately.** Because these files persist until deleted, the container's retention period does not remove them. Delete reports you no longer want.